Every morning, a surf-forecast service has Claude turn buoy readings into a short report that subscribers receive by email. Subscribers have no text box and no way to steer what the model writes. The developer wonders whether to register all of them with Anthropic anyway.

The registration in question is the Claude Platform user profile, which lets Anthropic tell one end customer's Claude API requests from another's. End users are the people outside a company who use its product or service, here the subscribers. When end users cannot direct or prompt the model, the step to take before creating any user profiles is to ask the Anthropic account team.

If the company later wants to offer zero data retention (ZDR), the account team can also say whether the ZDR terms requirement applies to the models offered and by what date user profiles should be set up.